# What the Handler Receives: Comparing Zoom Video SDK for Web Events

Handlers registered with `client.on` in the Zoom Video SDK for Web do not all receive the same kind of argument. The events reference shipped in the Zoom plugin, a partner-built Claude plugin in the anthropics/knowledge-work-plugins repository, shows no argument for some events, a bare boolean for others, and an object for most.

| Event | Fires when | Argument |
|---|---|---|
| `device-change` | Devices are added or removed | None |
| `caption-enable` | Captions are enabled or disabled | Boolean `isEnabled` |
| `caption-language-lock` | The language is locked or unlocked | Boolean `isLocked` |
| `caption-host-disable` | The host disables captions | Boolean `isDisabled` |
| `share-content-change` | The sharer switches windows or tabs | `{ userId: number }` |
| `device-permission-change` | Device permissions change | `name` and `state` |
| `individual-recording-change` | Individual recording consent is involved | `state` and optional `userId` |

The two device events sit at opposite ends. `device-change` passes nothing, so it does not say which device appeared or vanished. `device-permission-change` names the device as `'microphone'` or `'camera'` and gives the permission as `'granted'`, `'denied'` or `'prompt'`.

The `userId` field also varies. It is always declared on `share-content-change`, but it is optional on `individual-recording-change`. The `state` of that recording event is either a `RecordingStatus` or one of `'Ask'`, `'Accept'` and `'Decline'`.

```typescript
client.on('device-change', () => {});
client.on('caption-enable', (isEnabled: boolean) => {});
client.on('individual-recording-change', (payload: {
  state: RecordingStatus | 'Ask' | 'Accept' | 'Decline';
  userId?: number;
}) => {});
```